Sorting egress traffic by destination tells you which part of a Claude Enterprise MCP tunnel stack produced it. A connection to `elm.relay.anthropic.com` or `maple.relay.anthropic.com` comes from the tunnel client, which is named `tunnel-client`. A request to `api.anthropic.com` belongs to the setup component, named `setup`. Anything headed for your MCP servers is the work of the stack's proxy, `mcp-proxy`. The network must also provide DNS, and nothing has to be opened in the inbound direction.